Once an agent exists in Claude Managed Agents, two more beta calls in the Anthropic Python SDK get it into a session. The first builds an environment, for example with `"type": "cloud"` and networking of type `"limited"`. The second joins that environment's ID with the agent's ID and version and gives the session a title. Those calls are `client.beta.environments.create` and then `client.beta.sessions.create`.

```python
notes_env = client.beta.environments.create(
    name="notes-env", config={"type": "cloud", "networking": {"type": "limited"}}
)
notes_session = client.beta.sessions.create(
    environment_id=notes_env.id,
    agent={"type": "agent", "id": notes_agent.id, "version": notes_agent.version},
    title="Notes session",
)
```